**Where is `allowed_fallback_models`?**

*An error told me to check `allowed_fallback_models`. I fetched `claude-fable-5-2` from the Claude API with a plain request and can't find it.*

Retrieve the model again, this time sending the `server-side-fallback` beta (`server-side-fallback-2026-07-01`):

```text
GET /v1/models/claude-fable-5-2
```

With the beta on the call, you can see the model's `allowed_fallback_models`. That list shows which models it can fall back to under server-side fallback, the beta feature that retries a refused request on another model.

Choose your `fallbacks` entries from it. An entry gets a 400 "is not a valid fallback target" error when it names a model outside the list, the requested model itself, or a model that you can't access. Some models, such as Claude Haiku 5.5, have no fallback models at all.